At a mobile studio, the IT lead Ravi plans to block developers from loading plugins and MCP servers through command-line flags. Half the team works in VS Code and half in Xcode, and he worries that both integrations will break.

The managed Claude Code setting he is deploying, `disableSideloadFlags` (v2.1.193 or later), rejects flags including `--mcp-config` at startup. The VS Code extension needs no extra work: Claude Code still accepts a `--mcp-config` whose servers are all in-process entries with `type: "sdk"`, so the extension keeps working.

Xcode needs one more step. To let an app such as Xcode start Claude Code, Ravi lists that app's MCP server in `allowedMcpConfigFlagServers`, another managed-only setting, which lets the app pass its server while `disableSideloadFlags` is on.